**Created time and `BucketName` after a changed `RoleDigest`**

**Created time** on a stack's **Stack info** tab and `BucketName` on its **Outputs** tab decide your next step when **Test setup** fails for Enterprise Frontier Safeguards (EFS, in beta) storage because you changed `RoleDigest` in the CloudFormation command. Open the stack whose deploy succeeded in the AWS CloudFormation console to read them. Use the same check if you changed the organization ID and your stack's name differs from the one in the **Connect storage** dialog's command. Otherwise, a changed organization ID is fixed by rerunning that command; if Terraform stops, its message says what to add.